**Before I write any code, I want to check something. My understanding is that real-time captions in the Zoom Video SDK depend on both the session and the Zoom account being set up for it. Have I got that right?**

You have. The Windows live transcription example in the partner-built Zoom plugin, from Anthropic's knowledge-work-plugins repository, lists two prerequisites. First, live transcription must be enabled for the session. Second, you need a valid Zoom account that has the transcription feature. Both conditions are listed as requirements, so confirm the session setting and the account feature before relying on the example's C++ code, which starts captions with `startLiveTranscription()`.